Naming what an application needs most narrows the Claude lineup to one starting candidate. If latency and price must be as low as possible, consider Claude Haiku 5.5. If the coding, agent, or enterprise workload is well scoped and calls for both speed and capability, consider Claude Sonnet 5.6. Complex agentic coding and enterprise work points to Claude Opus 5.6, and a need for the highest available capability points to Claude Fable 5.2. These four pairings make up the model selection matrix for Claude Platform.